**From server address to request parameter**

An MCP client wants a token for the server located at `https://mcp.example.com`. To tell the authorization server which resource that is, it percent-encodes the address into `https%3A%2F%2Fmcp.example.com` and adds it to the authorization request:

```
&resource=https%3A%2F%2Fmcp.example.com
```

This is the RFC 8707 `resource` parameter, which the 2026-07-28 Model Context Protocol authorization specification requires clients to send.